# Claude for Teachers: individual accounts compared with school and district accounts

Anthropic released Claude for Teachers in two stages in 2026, first to educators and then to their organizations.

| | Individual educators | Schools and districts |
|---|---|---|
| Start | July 2026 | August 28, 2026 |
| Who is verified | A U.S. K-12 educator | A school or district administrator |
| Price | Free | Free for qualifying organizations through July 30, 2028 |
| Usage limits | The individual account limits | The same limits as individual accounts, at no cost |

**What the first release brought.** In July 2026, verified educators gained premium Claude capabilities. These included teaching skills grounded in learning science and a direct link to academic standards in all 50 states, along with high-quality curricula mapped to those standards.

**What the organizational version adds.** School and district leaders can gather educators and staff into one centrally managed organization governed by a single set of K-12 Terms. Enterprise features come with it, among them single sign-on, role-based access controls, and domain claiming. Overage billing stays off by default and applies only if administrators opt in.

**Who holds the agreements.** In the organizational version, the terms and privacy agreement are held by the school or district. Anthropic supplies K-12 Terms and a Data Processing Agreement at the school and district level, which puts the whole organization under one set of FERPA-aligned commitments.

**How a teacher crosses over.** Domain capture moves teachers into the centrally managed account if they had already verified on the school or district's domain.